**Q: Two scripts to write this week: one sends prompts through Claude's Messages API, the other calls the Compliance API. Which key do I create for each?**

Create one of each kind. Claude Platform has two kinds of API key, each named for its main job. The Messages script needs a Developer API key, which works with the APIs that call Claude, such as Messages, Files, and Managed Agents. The Compliance API script needs an Admin API key, which works with the APIs that manage and report on an organization, such as the Admin API and the Compliance API. Reusing the Admin API key for both scripts won't work, because an Admin API key can't call Claude.